To keep model-authored values off the screen, the anthropics/commerce-agents reference agents split the work of a UI card in two. Every fact on it, whether a title, price, image, metric value or change record, comes from the server, which looks it up in records returned by tools in the current session. The model contributes only its choices: the ids, the ordering, a reason or note per item, and the basis for comparison. It passes those as tool arguments, because under the presentation contract described by the commerce-ui-tools skill, each component is a tool.